**Avoiding a second copy of your host rules in TypeScript**

You already have a function, `isAllowed`, that your URL policy uses to return true or false for a URL in a `navigate` call. Run page requests through it as well. On a Playwright browser context inside the driver class:

```typescript
await context.route("**/*", (route) =>
  isAllowed(route.request().url()) ? route.continue() : route.abort("blockedbyclient")
);
```

Permitted requests continue and the others are aborted. Python drivers write `route.request.url` and `route.continue_()`. This callback, invoked before each request, is the driver's request hook for the browser toolset (beta in Anthropic's TypeScript and Python SDKs). Expect it to miss redirect hops, WebSocket handshakes and requests from service workers.